Silence on a streaming connection does not signal a failure when the executor model has just called the advisor tool, a beta feature of the Claude API that brings in a stronger model for guidance. No content events arrive until the advice is ready. A quick consultation may pass with nothing sent at all. During a longer one, the connection carries only the standard SSE `ping` keepalive, which appears about once every 30 seconds.